"What here will break long after we've all forgotten about it?" asks a developer at a land-surveying firm, reviewing the link between Claude and the firm's parcel-map tools.

The longest-lived credential on a Claude Enterprise MCP tunnel is the certificate authority (CA), which signs the server certificate. A CA created by the tunnel stack's setup component is valid for 5 years, and its expiry causes requests to fail.

Replacing it is the developer's job, and it starts with a request to an Owner (Owner or Primary Owner) for a new setup token, the 1- or 7-day credential that allows adding, viewing, and revoking the tunnel's CAs. Room matters as well. A tunnel holds just 2 CA certificates that aren't revoked, and an expired one still occupies a place. At that limit, claude.ai shows "Limit of 2 certificates reached" or setup fails.